**Q: Could you walk me through getting the ext-apps library into my widget HTML, both the build step and the page itself?**

The `build-mcp-app` skill in Anthropic's `mcp-server-dev` plugin does it in two halves. At build time, `createRequire(import.meta.url)` supplies `require.resolve`, the `app-with-deps` browser bundle is read as UTF-8, its export is rewritten into a global, and the result replaces the `/*__EXT_APPS_BUNDLE__*/` placeholder:

```ts
import { readFileSync } from "node:fs";
import { createRequire } from "node:module";
const require = createRequire(import.meta.url);

const bundle = readFileSync(
  require.resolve("@modelcontextprotocol/ext-apps/app-with-deps"),
  "utf8",
).replace(/export\{([^}]+)\};?\s*$/, (_, body) =>
  "globalThis.ExtApps={" +
  body.split(",").map((pair) => {
    const [local, exported] = pair.split(" as ").map((s) => s.trim());
    return `${exported ?? local}:${local}`;
  }).join(",") + "};",
);

const widgetHtml = readFileSync("./widgets/widget.html", "utf8")
  .replace("/*__EXT_APPS_BUNDLE__*/", () => bundle);
```

Inside the MCP-app widget, `App` comes from `globalThis.ExtApps`, and the instance is created with a name and version inside an async IIFE (immediately invoked function expression):

```html
<script type="module">
/*__EXT_APPS_BUNDLE__*/
const { App } = globalThis.ExtApps;
(async () => {
  const app = new App({ name: "…", version: "…" }, {});
  // …
})();
</script>
```